# Worked example: a Linux developer's day with Claude Code 2.1.335

Priya uses Claude Code on a Linux desktop and on a build server that she reaches over SSH. Her organization signs people in to its gateway through an identity provider. Both machines run version 2.1.335, released on December 3, 2026, and four additions from that release shape her day.

On the build server she types `/login`. The release added a way to finish signing in to an organization's gateway through its identity provider from that command, both over SSH and on Linux with no display, and her server session matches that description.

Back on her desktop she can use two entry points that 2.1.335 brought to Linux desktops: the `/desktop` command inside a session, and its command-line counterpart.

```
claude --desktop
```

Later, in the terminal, Claude's reply names a file and a line. She clicks the path, and nothing opens, because her window is 100 columns wide. Click to view, added in this release, has three conditions: fullscreen outside VS Code, a git repository, and a window 110 columns or wider. She already meets the first two, so she widens the window and clicks again. The file appears beside the chat at the line named. Paths in tool rows respond to a click in the same way.

Finally, a colleague asks whether her claude.ai account is in the Cyber Verification Program. She runs `/access`, which the release added for viewing the verification programs that an account is in.